The directory is one of the places where the plugins listed in claude.ai and the Claude desktop app come from, and Anthropic checks the plugins listed in it. Every version of a directory plugin gets automated validation and a security scan. The checks stop there: a plugin added from a marketplace URL, or one that the user uploads, isn't covered. Add plugins of those two kinds only from sources you trust.